**Resuming a conversation that a background session is already running**

Suppose you are in Claude Code's agent view and try to pick a conversation back up with `/resume`, but a background session is still running it. Either continue your work in the existing background session, or stop that session first and repeat the attempt afterward. Claude Code signals this situation with a message that contains the words `running in a background agent`.